**What AirOps built on Claude Managed Agents and the Claude Agent SDK**

To ship agents into content marketing, AirOps relied on Claude Managed Agents together with the Claude Agent SDK. What it built on top of them includes Quill, Playbooks and Inbox, and the three together go by the name AirOps Next. The company described this build in its Code w/ Claude 2026 talk, "How AirOps chases friction to build AI products with Claude."